**My teardown script waits for zero pods in `cma` before uninstalling the Managed Agents charts, and it never gets there. What's the right condition?**

Zero pods is too strict if your self-hosted Claude Managed Agents install on Kubernetes has `cma-egress` pods, because those stay until the charts are uninstalled. After you stop the dispatcher and delete the sandboxes, wait for three things to go: the sandboxes, their pods, and their volumes. Repeat this command until they have:

```bash
kubectl -n cma get sandboxes,pods,pvc
```

Then remove both charts and both namespaces, which deletes everything left in them, Secrets included:

```bash
helm uninstall cma --namespace cma
helm uninstall cma-server --namespace cma-server
kubectl delete namespace cma cma-server
```